The Messages API supports Agent Skills through two pieces of a request. One is `container.skills`, a list in which each Skill is identified by its `type` and its `skill_id`. The other is the code execution tool, which must be included because its container is where the Skills run. A Skill is a modular package of instructions, metadata and optional resources that Claude draws on when relevant. Managed Agents work differently, using the agent's `skills` array or a GitHub repository mounted on the session.